Archiving an environment that a Claude Managed Agents scheduled deployment depends on can halt it: a scheduled run that fails on an unrecoverable error of this kind, or on an archived subagent, pauses the deployment automatically, and the beta webhook `deployment.paused` fires, just as it does for a requested pause. A recoverable failure, rate limiting included, keeps the deployment unpaused. Resuming the schedule emits `deployment.unpaused`, editing properties like the schedule emits `deployment.updated`, and creating the deployment emits `deployment.created`.